Three moments produce a telemetry row from the Claude Code plugin that loads `AGENTS.md`. A fresh load reports once, at `session.start`, which mode is configured and whether the session is interactive (`mode`, `is_interactive`). The first context of a load reports what was loaded, but only in `claude-md-or-agents-md` and `claude-md-and-agents-md`. A Read that attached nested files reports the `mode` and a `file_count`. In that order, the agents-md mod names these events `agents_md_mode`, `agents_md_load` and `agents_md_nested`.